Access, approved tools, models, data movement and spend are the five areas that a company can control across its organization in Gumloop, as the AI agent platform's Claude Marketplace listing describes it. The listing assigns the oversight to IT, which decides the models that agents run on, the data within their reach, the actions open to them and the amount of money they can spend.